**Two skills compared: `workday` and `workday-tools-only` in Sana from Workday**

Among the skills (named sets of instructions) in the Sana from Workday plugin for Claude, two have similar names and different jobs. One is chosen by what the user asks about, and the other by what the session can do.

| | `workday` | `workday-tools-only` |
|---|---|---|
| Applies when | The user has any question about their employer, workforce, or HR | A Workday session has tools but cannot read MCP resources |
| Instruction to Claude | Read the live `workday-agent-routing` skill before the first Workday call | Prefer two named tools as the substitute |
| Identifiers in its description | `workday-agent-routing` | `ListMcpResourcesTool`, `ReadMcpResourceTool`, `list_workday_plugin_skills`, `get_workday_plugin_skill` |

The `workday` skill is described as a "Workday HR assistant." Its subject is the user's question, and its reading step comes ahead of any call to Workday.

The `workday-tools-only` skill answers a technical limit. MCP is the Model Context Protocol, and the skill's description identifies a session that cannot read MCP resources by what is missing: no `ListMcpResourcesTool` or `ReadMcpResourceTool`. In that situation Claude is told to prefer `list_workday_plugin_skills` and `get_workday_plugin_skill`.

Both skills belong to the same plugin, so they fall under the same terms. Use of Sana from Workday is subject to the customer's Workday Universal Main Subscription Agreement (UMSA) and to the End-User License Agreement at https://www.workday.com/en-us/legal/end-user-agreement.html.